# Decision Guide: Where Does My Feature Live in the Zoom Video SDK for Linux?

The Zoom plugin in anthropics/knowledge-work-plugins includes a singleton-hierarchy guide for the Zoom Video SDK for Linux. It sorts tasks into three navigation patterns, and the way to choose among them is to ask what the application is trying to accomplish.

**Is the application doing something itself?** Find the helper, the object that controls that feature.

- Turning on your own audio: `getAudioHelper()->startAudio()`
- Turning on your own video: `getVideoHelper()->startVideo()`
- Sharing your screen: `getShareHelper()->startShare()`
- Posting a chat message: `getChatHelper()->sendChatToAll()`

**Is it receiving something from other participants?** Subscribe to user pipes or implement delegate callbacks. User pipes are per-user objects that deliver raw video and raw share data. Delegate callbacks are methods you write and the SDK calls when an event occurs.

- Raw audio does not come through a user pipe. Call `getAudioHelper()->subscribe()`, then choose the callback by the form you want: `onMixedAudioRawDataReceived()` delivers mixed audio, and `onOneWayAudioRawDataReceived()` delivers audio per user.
- Incoming chat messages are picked up by implementing `onChatNewMessageNotify()`.
- Commands, the custom messages participants exchange over the command channel, are picked up by implementing `onCommandReceived()`.

**Is it injecting custom data?** Set virtual devices in the session context, the structure passed when joining. This has a timing condition: the devices must be set before the join takes place.

Chat shows how one feature can fall under two patterns. Sending goes through the chat helper, while receiving goes through a callback in the delegate. Audio uses the audio helper in both directions, with `startAudio()` for your own audio and `subscribe()` plus a callback for raw incoming audio.